Keeping a secret out of an agent's prompt and sandbox in self-hosted Claude Managed Agents is the job of credential vaults. Approving or refusing a tool call ahead of execution belongs to permission policies, and narrowing the set of hosts reachable from sandboxes belongs to the egress gateway. Learning from session transcripts that an agent behaved riskily is what risk detection provides, and you can run it together with the other three.